**400 after moving `CLAUDE.md` out of `system`**

*Shipped a safety fix: file removed from `system`, now sent as a tool result. Old sessions return 400. I only deleted text, how is that a problem?*

Deleting text is an edit. Claude's replayed `thinking` blocks are checked against the conversation that came before them. Taking a file or stored memory out of a running conversation's `system`, or out of its opening message, invalidates all earlier thinking. On the Claude API this was observed as a 400 with `prefix_mismatch_behavior` set to `"error"`.

Start new conversations with the `tool_result` form. For running ones, either keep `system` and the opening message as last sent and append new versions as `tool_use` / `tool_result` pairs, or move the text and delete all earlier `thinking` and `redacted_thinking` blocks once, between tool rounds, recording that strip.